**Q: I've reviewed prior auths for years, and the close calls worry me most. What does Anthropic's skill do when Claude isn't sure?**

It asks Claude to say so. The Intake & Assessment subskill of the Prior Authorization Review skill, in the anthropics/healthcare repository, calls for "honest confidence": low confidence should trigger warnings or human review. Borderline cases are to be flagged for human review as well. One concrete trigger applies to clinical extraction. If overall confidence is below 60%, Claude is to display a low confidence warning, list the weak areas and offer three options: continue (which may result in a pend or denial), request additional documentation, or abort. All of the skill's recommendations are drafts that require professional review before they become final.